To keep dependencies light, a coworking space's developer plans to follow her room-booking agent with `httpx`, which the project already uses. For receiving Claude Managed Agents session events in Python, the recommended route is the Anthropic SDK, through `client.beta.sessions.events`, ahead of raw `requests` or `httpx`. It installs with `pip install anthropic` and offers `.list(...)` for polling, `.stream(...)` for live events and `.send(...)` for replies.

```python
import anthropic

client = anthropic.Anthropic()  # credentials come from the environment
events = client.beta.sessions.events.list(session_id=session.id)
for event in events.data:
    print(f"{event.type}: {event.id}")
```

Hand-rolled loops carry a known trap. `timeout=(5, 60)` and `httpx.Timeout(120)` are per-chunk read timeouts that reset on every byte, so a trickling response can block forever. If she hand-rolls anyway, she needs her own deadline, using a loop-level `time.monotonic()` check or `asyncio.wait_for()`.